**Anthropic's meeting invitation for Google Cloud Next**

Anthropic invited people to meet with its AI experts during Google Cloud Next, using dedicated meeting spaces that it had for the event. The invitation appeared on a claude.com page titled "Google Cloud Next: Elevate Your Cloud With Claude" and carried the heading "Meet with us at Google Cloud Next." In it, Anthropic named two things it planned to showcase: how Claude can enhance a company's business intelligence, and how Claude can accelerate end-to-end customer experiences.